# Signing the two Zoom RTMS handshakes

Each of the two Zoom RTMS handshakes, one on the signaling (control) WebSocket and one on the media (data) WebSocket, carries a `signature` field computed the same way. The signed string is `${clientId},${idValue},${streamId}`, the key is the client secret, and the output is a hex-encoded HMAC-SHA256 digest. Meetings and webinars put `meeting_uuid` in the `idValue` position, while Video SDK puts `session_id` there. In the Zoom plugin's SDK-free RTMS example from anthropics/knowledge-work-plugins, the helper that does this is named `generateSignature`:

```javascript
const signature = generateSignature(CLIENT_ID, idValue, streamId, CLIENT_SECRET);
```